Stored file IDs have a limited useful life if the upload was given an expiry. A C# application that saves the `ID` of a Claude Files API upload and puts it in later Messages API requests will see those requests fail once the file has expired. The time to compare against is `ExpiresAt` on the file's `FileMetadata`, which follows from the `ExpiresInSeconds` value chosen at upload in the Anthropic C# SDK (12.41.0 or later, `client.Files`, no beta header).